A corporate development analyst has a target's share price, share count, total debt and cash balance, and needs to turn them into a figure for the whole business before working out its cost of capital. The dcf-model skill in Anthropic's financial-services GitHub repository gives three formulas for the capital structure block of its WACC (weighted average cost of capital) sheet:

```
Market Cap = Price × Shares
Net Debt = Total Debt - Cash
Enterprise Value = Market Cap + Net Debt
```

Market capitalization multiplies the current stock price by shares outstanding, and both are linked from the model's DCF (discounted cash flow) sheet. Net debt subtracts cash and equivalents from total debt, two values entered as inputs. Enterprise value adds market cap and net debt. The skill needs that total because it is the denominator for the equity and debt weights in the WACC.